**Q: I'm building a Zoom app with Claude and I keep guessing at which permission each API call needs. Does the Zoom plugin for Claude include a lookup table for that?**

Yes. The Zoom plugin in Anthropic's knowledge-work-plugins GitHub repository, found under `partner-built/zoom-plugin`, has an OAuth skill with a reference file at `skills/oauth/references/granular-scopes.md`. The file is a set of tables that pair each Zoom API endpoint with the granular OAuth scopes listed for it, meaning the fine-grained permission strings tied to individual operations. It is grouped by product, with headings such as Conference Room Connector (CRC), Zoom Meeting and Zoom Phone. The file credits Zoom's own developer documentation page on granular OAuth scopes as its origin: https://developers.zoom.us/docs/integrations/oauth-scopes-granular/.